Claude's text generation, as taught in the Claude Academy course "Claude with Amazon Bedrock", has three phases. Tokenization breaks the input into smaller chunks called tokens. Prediction calculates a probability for each possible next token. Sampling then selects one token based on those probabilities. For the prompt "What do you think?", prediction might give "about" a 30% chance and "would" a 20% chance. The process repeats token by token until the response is complete.